**Which web fetch version do `use_cache` and `response_inclusion` need?**

*I'm still on `web_fetch_20250910` with the Claude API and figured every version takes the same options. Can I just add `use_cache` and `response_inclusion`?*

Not on that version, because both optional parameters arrived in later releases of the web fetch tool. `use_cache`, which controls whether cached content may be returned, requires `web_fetch_20260309` or later. `response_inclusion` requires `web_fetch_20260318` or later, so that version supports both. To bypass the cache and get fresh content:

```json
{
  "type": "web_fetch_20260309",
  "name": "web_fetch",
  "use_cache": false
}
```

On Microsoft Foundry, deployments hosted on Azure support only `web_fetch_20250910`, which leaves them without cache bypass or response inclusion.